**I thought skills were only a claude.ai chat thing. I spend most of my day in the terminal and in Microsoft 365. Any use for me?**

Skills reach beyond claude.ai and the Claude desktop app. From the Claude Code CLI, you can create, install, and invoke skills, which covers your terminal time. You can also use your skills while you work in the Microsoft 365 add-ins.

A skill is a directory of instructions, scripts, and resources that Claude loads to handle a specific task, with a `SKILL.md` file defining when it activates and which instructions Claude follows.